**Making an orchestrator's reply usable as a prompt**

When a model's reply is passed on directly as another model's prompt, any extra commentary would travel along with it. The Claude Cookbook's Haiku sub-agent recipe tells Claude Opus 5.5, "Output only the prompt and nothing else," and then uses the response text as the Claude Haiku 5.5 sub-agent prompt. Opus is also told the limits of its readers: "Each sub-agent only has access to a single quarter's earnings report." Both sentences belong to the user message built in the Python function `generate_haiku_prompt`.